`project_name` lookups label a Usage and Cost Analytics API cost report grouped by project (beta, Claude Enterprise). Request Get Chat Project Usage or Get Project Usage from the Claude Enterprise Analytics API with `starting_date=2026-11-01` and `ending_date=2026-12-01` for November 2026; the end date is exclusive. Then match `project_id` to each row's `claude_project_id`. In this Python function, `rows` are the SDK's cost rows and `projects` are the collected lookup records as dictionaries:

```python
def print_labeled(rows, projects):
    names = {p["project_id"]: p.get("project_name") for p in projects}
    for row in rows:
        project_id = row.group.claude_project_id
        print(names.get(project_id) or project_id, row.cost.amount)
```

The fallback to the ID handles a project that has no name.